An engineer migrating a Claude-powered real-estate listing writer did a quick mechanical sweep of the old prompt before testing models. Having heard that cleanup can rescue cheaper settings, he assumes his sweep already delivered that benefit.

The evidence does not stretch that far. In an eval-driven cost-reduction search, a cell is one pairing of model tier and effort level. The measured rescue of a cheaper cell, from 0.64 to 0.98, came from round-3 transcript-driven cleanup on the frozen model. Whether the lighter mechanical audit run before the grid search (Step 1) recovers such cells alone is untested. In an earlier program, audited cells scored far above swap-only cells on the same eval, which suggests the audit recovers much of the gap, but that is suggestive rather than measured for this re-probe.

He should still run the prompt climb, then re-probe one cheaper cell and measure it on his eval.